**Q: Our gateway will rate-limit MCP traffic per tenant using a mirrored header. Servers validate those headers anyway, so we can always trust them, can't we?**

Not always. The headers are validated only in protocol versions that require it. SEP-2243, the MCP proposal created 2026-02-04 for the Streamable HTTP transport, says that intermediaries enforcing policy on mirrored headers (values copied from the JSON-RPC body), such as routing or rate-limiting by tenant, SHOULD verify that the `MCP-Protocol-Version` header indicates a version requiring header–body validation. When the version is older or the header is absent, the gateway SHOULD reject the request rather than trust unvalidated header values.

The SEP is Final and kept as a historical record, so check the current MCP specification for authoritative requirements.